# Handover note for an incoming claude.ai admin: Plugin security scanning

You now look after custom Agent Skills (directories of instructions and optional scripts for Claude) in our Claude Enterprise organization. Here is what you should know about the automated security scan.

**Where the control lives.** In claude.ai, open **Organization settings** and go to the **Policy settings** page (https://claude.ai/admin-settings/plugins/policy). The setting is called **Plugin security scanning**. Claude Enterprise organizations can turn it on, and it covers claude.ai and Claude Cowork. The Claude API is outside its reach.

**What it picks up.** Scanning looks forward from the moment it is switched on: it applies to Skills that members upload or edit in claude.ai or Cowork after that point. Anything that was already in the organization at switch-on is not covered. It also doesn't apply to organizations with certain data handling configurations, such as customer-managed encryption keys (CMEK), zero data retention (ZDR), or HIPAA readiness.

**What members will see.**

| Scan state | Can the Skill be used? |
| --- | --- |
| Failed | No, it is blocked |
| Not yet completed | No, it is blocked |
| Passed with a warning | Yes, behind a caution notice |

**Who can make an exception.** Requests to unblock will come your way, so check your role first. Organization owners can allow some Skills that failed the scan, and so can members whose custom role can manage **Libraries**. The word "some" matters: don't promise that every failed Skill can be allowed.